**What should go alongside `strictPluginOnlyCustomization` in Claude Code?**

*We've locked user and project customizations. People can still install plugins and pass things in on the command line, though. What else do I need?*

Two other Claude Code managed settings cover those routes. `strictPluginOnlyCustomization` blocks skills, agents, hooks and MCP servers from user and project sources. Pair it with `strictKnownMarketplaces` to choose which marketplaces users can install plugins from. Then add `disableSideloadFlags`, which rejects the CLI flags that sideload plugins, agents and MCP servers for a single run. This `managed-settings.json` combines the first two, allowing one GitHub marketplace:

```json
{
  "strictPluginOnlyCustomization": true,
  "strictKnownMarketplaces": [
    { "source": "github", "repo": "acme-corp/plugins" }
  ]
}
```